**What could the IRC's health teams see with the Claude dashboard that they couldn't see before?**

Trends that run across several months. Anthropic's customer story on the International Rescue Committee (IRC) lists multi-month trend analysis as one outcome of the offline health dashboard that the IRC built with Claude Enterprise. The dashboard is a single HTML file into which staff drag and drop a facility's Excel file of aggregate data. Before it existed, teams reviewed their data one month at a time, and the story says this kind of analysis was impossible under that routine. With the multi-month view, the IRC's team in the Burkina Faso pilot caught a spike in respiratory infections in February 2026.